A theater ticketing startup worries about a naming clash. Its agent already has an uploaded guide called `refund-policy`, and both the box-office codebase and the mobile codebase contain guides with that same name. The developer starts drafting a renaming scheme so that none gets dropped.

Nothing is dropped in Claude Managed Agents. Attached skills, listed in the agent's `skills` array, coexist with repository skills, which are discovered at session start in the root `.claude/skills` directory of each repository mounted through `github_repository` (cloud sandboxes only). When a repository skill shares a name with an attached skill, or with a skill from another mounted repository, both remain available, and each is announced with its own path.

All three `refund-policy` skills therefore stay usable in one session that mounts both repositories from the start, told apart by their paths. Renaming isn't needed to keep them.